A protein engineer has a shortlist of small designed binders and wants to know whether they resemble proteins that have been given to patients. Binder Gauntlet, a skill for designing and checking de novo miniprotein binders in the anthropics/life-sciences GitHub repository, offers a yardstick in its back-tests page, `binder-gauntlet/backtests.md`. The page notes that no validated computational developability rule set exists for de novo miniproteins, so it supplies a reference panel instead.

The panel holds 24 proteins with public sequences. Sixteen are marketed or clinical-stage, and eight are research proteins. The research group covers published de novo binders and folds, plus engineered scaffolds that stand in for clinical scaffold drugs of the same classes whose sequences are not public. The engineer computes the same descriptors for the designs and reads them beside the panel's ranges. Nothing in the panel is a pass line.